An analyst at a family office is told to find stocks that look cheap, and she needs a concrete definition of cheap. The value screen in the idea-generation skill, part of Anthropic's anthropics/financial-services repository, supplies six criteria:

- P/E (price to earnings) below the sector median
- EV/EBITDA (enterprise value to earnings before interest, taxes, depreciation and amortization) below its historical average
- Free cash flow yield above 5%
- Price/book below 1.5x
- Insider buying in the last 90 days
- Dividend yield above the market average

The benchmarks differ from line to line: P/E is set against the sector, EV/EBITDA against history, and dividend yield against the market. The skill cautions that screens surface candidates, not conclusions, so she still owes fundamental work on any name that passes.